**Counting the prompts a fan-out dispatches**

Eight accepted subtasks lead to sixteen dispatched prompts in Anthropic's Python orchestration mode example for the Claude API: eight for the work and eight more to verify it, since every result is paired with a verifier. Reserve the mode for work that justifies that token cost. No verifier begins until the slowest subtask has returned. The two waves share one worker pool, a `ThreadPoolExecutor` whose `max_workers` is `MAX_CONCURRENT` (10 in Python; the PHP port is sequential).

```python
results = list(pool.map(run_one, subtasks))
...
verdicts = list(pool.map(run_one, verify_prompts))
```